Marisol, a line cook, tallies her glasses of water with a marker on a strip of tape at her station, and the tape gets soaked before the dinner rush. She has an iPhone and a Claude Pro plan.

Claude for iOS can build her a custom widget. In a chat she writes, "Make me a water tracker widget," and then adds the result to her Home Screen. If she would rather not describe it from scratch, she can start from a template in Settings > Widgets in the Claude app. The same approach works on an iPad.

Custom widgets are in beta on the Pro, Max, and Ultra plans. An incognito chat can't make one, so Marisol uses a regular chat. Her tracker is separate from the Claude widget that starts a new chat, dictation, or a photo.